Whether a run met each expectation, and on what evidence, is recorded item by item by the grader agent of skill-creator, a plugin in Anthropic's anthropics/claude-plugins-official repository. An item states the expectation in `text`, gives a true or false verdict in `passed` and supports it with `evidence`. The overall picture, counts of `passed`, `failed` and `total` plus a `pass_rate` (0.67 for 2 of 3 in the documented example), is kept separately. The items form the `expectations` array of `grading.json`, and the aggregate is its `summary` object.